**Q: I found SEP-2663 and it says "Final." Can I implement MCP tasks straight from that document?**

Treat it as background rather than as the rulebook. SEP-2663, titled Tasks Extension, is a Model Context Protocol (MCP) proposal on the Extensions Track. It was created on 2026-04-27 by Luca Chang and Caitie McCaffrey on behalf of the Agents Working Group, and it has reached Final status. Final means the text is kept as a historical record of the design as it was accepted. Protocol changes made after finalization are not folded back into it. For authoritative requirements, work from the current MCP specification and its changelog, and read SEP-2663 to understand why tasks were designed the way they were.